A Kubernetes install of self-hosted Claude Managed Agents puts the dispatcher and sandbox pods in the namespace `cma` and the servers in `cma-server`. To open a route to those servers, the sandboxes chart has to be told which pods they are and which port they use: pods labeled `anthropic.com/role: server`, on port 8400. Inside the `egress` block of `cma-values.yaml`, that is written as `cmaServer: {pods: {namespace: cma-server, matchLabels: {anthropic.com/role: server}}, port: 8400}`. The value's full name is `egress.cmaServer`.